**`product_surface` is an open set and can be null**

The `product_surface` field of a Claude Compliance API local session, which names the product the session ran in (for example `claude_code` or `cowork`), doesn't have a fixed list of values. New values appear as coverage expands, so any value you don't recognize should be treated as opaque. The field's type is string or null, and it is `null` when the surface was not recorded.